**Q: I assumed we'd let people into Claude Enterprise first and switch on monitoring once we see real usage. Is that the usual order?**

The recommended order puts visibility before go-live. A Claude Enterprise rollout plan runs in this sequence:

1. Structure
2. Access
3. Governance
4. Spend
5. Visibility on
6. Go-live by group

Structure leads because the other decisions attach their settings to the groups it defines. Visibility is switched on ahead of go-live so that the record is running before members are in. The last step happens group by group. To turn the list into a plan you can bring to your stakeholder kickoff, put an owner and a start date on each of the six steps.